Guiding a customer to the next steps in the insurance process and closing out the conversation is how Claude finishes, after any follow-up questions are answered. Earlier in the same chat come a quote produced with an API tool, a nudge back to car insurance when the customer strays to subjects other than insurance or cars, electric vehicle answers with links to sources, and a warm greeting at the start. This arc is the example ideal chat interaction for car insurance in Anthropic's customer support agent guide.